Once a minute, under default settings, a self-hosted Claude Managed Agents server tests whether its inference provider (the place it sends model calls) accepts its credential. For as long as the provider rejects it, the readiness probe returns `503`. Both parts are adjustable. The `60s` period comes from `health.check_interval` (`CMA_HEALTH__CHECK_INTERVAL`) and can't go below `5s`. Whether a rejection produces the `503` is controlled by `health.upstream_affects_readiness` (`CMA_HEALTH__UPSTREAM_AFFECTS_READINESS`), which defaults to `true`.